**We're running a self-hosted sandbox worker for Claude Managed Agents on Claude Platform on AWS. I'd like to keep its permissions tight. What should it get, and which identity do I attach it to?**

`AnthropicSelfHostedEnvironmentAccess` is built for this. It is the narrowest AWS managed policy sufficient for a self-hosted sandbox worker, and it belongs on the IAM principal that your environment worker authenticates as.

The policy grants six actions: `GetEnvironment`, `ProcessEnvironmentWork`, `GetSession`, `UpdateSession`, `GetSkill`, and `CallWithBearerToken`. `ProcessEnvironmentWork` authorizes work routes such as `GET /v1/environments/{id}/work/poll` and the `ack`, `heartbeat`, and `stop` calls on a work item. `CallWithBearerToken` permits authentication with an API key.